**Troubleshooting the Claude Academy connector**

These entries cover the read-only connector through which Claude searches and reads Claude Academy, Anthropic's learning site.

**Symptom: no response, or a connection error.**
The endpoint is exactly https://academy.claude.com/mcp, and a trailing slash is fine. Load that address in a browser. A short JSON configuration means the server is up and the fault is on the client side. Check that the connector is enabled in the chat's tools menu or, in Claude Code, run `/mcp`. If your network blocks academy.claude.com, ask your IT team to allow it.

**Symptom: Claude can't find something that is on the site.**
The search index refreshes with each site release, so very new content can lag briefly, and search covers English content only. Try a broader keyword, or hand Claude the page URL and ask it to read that page.

**Symptom: `not_found` or `invalid_path` when opening a URL.**
The connector reads an item from the path of the link you supply, such as /tutorials/…, /courses/…, or /use-cases/… on academy.claude.com, or from the full URL starting with https://. A typo produces `not_found`. Recheck the link, or have Claude search first and use the URL from a result.

**Symptom: progress and completion badges are missing.**
This is expected behavior. Only public learning content passes through the connector. To see your progress and completion badges, sign in at academy.claude.com.

For problems not listed here, use the support messenger in the corner of any Academy page.